Every call that a real-estate listing writer makes to Claude ends with the same log line: "done". When an agent complains about an odd listing, the support engineer cannot tell whether Claude finished, was cut off or declined.

The Claude API already reports this. Each response has a `stop_reason` field saying why generation ended, and it holds one of seven values:

- `end_turn`: Claude finished naturally.
- `max_tokens`: the `max_tokens` limit was hit.
- `stop_sequence`: a custom stop sequence was hit.
- `tool_use`: Claude wants to call a tool.
- `pause_turn`: the model paused and can be resumed, as in agentic flows.
- `refusal`: Claude refused for safety reasons.
- `schema_enforcement_failed`: the output never matched the supplied schema.

With the Python SDK the value is an attribute of the response, so the log line can record it directly:

```python
print(response.stop_reason)
```